**Q: I'm new to all this and run a small consultancy. Where do my people study for a Claude certification, who can sit the exam, and does joining cost anything?**

A: Preparation courses for each Claude credential are available in the Anthropic Partner Academy, Anthropic's free training platform for partners. The exams themselves are available to members of the Claude Partner Network, so a firm needs to be in the network for its people to take them. Firms can join the Claude Partner Network and register their practitioners at claude.com/partners, and membership is free. These details come from Anthropic's July 23, 2026 announcement of the expanded Claude Certification Program.